**Tab management results carry no separate text**

Opening, switching, listing or closing a tab gives Claude no confirmation line, string or image. The successful result consists of the `browser_state` block alone, which comes from the state report of your driver (the code that operates the browser). Your code still has to return the expected value for each action in the beta SDK browser toolset for Python and TypeScript: one tab entry from `new_tab`, one from `switch_tab`, a list of entries from `list_tabs`, and nothing from `close_tab`.